**Writing a switch over grader results for Claude Managed Agents. Which values mean the outcome is over?**

Four of them. In Claude Managed Agents (beta), the grader reports each verdict in the `result` field of a `span.outcome_evaluation_end` event, and these values end the outcome:

- `satisfied`: the work met the rubric.
- `max_iterations_reached`: no more grading cycles, although the agent may run one final revision before the session goes idle.
- `failed`: the rubric fundamentally doesn't match the task, for example when it contradicts the description.
- `interrupted`: a `user.interrupt` arrived while the outcome was active.

The fifth value, `needs_revision`, belongs in a separate branch. It is not terminal: the agent starts another iteration and the session keeps running, so treat it as a progress update.